To get an internal investigation summarized for a specific reader, a user of Anthropic's employment-legal plugin (in the claude-for-legal repository on GitHub) can type "draft a summary for [audience]" or invoke the slash command below.

```
/employment-legal:investigation-summary
```

Either route leads to instructions that have Claude ask who will read the summary and which decision or action it is meant to support. This audience-summary workflow is Mode 5 of the plugin's internal-investigation skill.